`created_at[gte]`, `created_at[gt]`, `created_at[lte]` and `created_at[lt]` restrict `GET /v1/organizations/plugins` to a date range, and each takes an RFC 3339 timestamp. In the Claude Enterprise Plugins API, one use of them is unsafe: `created_at[gt]` should not be relied on to find plugins added since your last listing. A plugin might enter the list with a `created_at` earlier than the time you last listed. Fetch the full list and compare its `id` values with the earlier list's.